**Spend limits by user in Claude Enterprise**

Spend limits by user is the list in Organization settings → Usage that Claude Enterprise admins should review before Standard and Premium seats migrate to Claude Enterprise seats. Any limit there that won't cover a user's full usage should be raised. Group spend limits also stay in place and apply to all usage, so they belong in the same review. If a spend limit has been set for the usage-based seat type, it needs a check too.